**Chainguard Harness just reads source code without running it, right?**

No. According to Anthropic's November 4, 2026 description, Chainguard Harness builds applications from source in an isolated microVM, a small virtual machine, and then probes the live app for exploitable vulnerabilities. The testing is done against a running application. It also helps teams fix what Claude finds, offering custom remediation recommendations for vulnerabilities that are reproducible. Chainguard Harness is listed on Claude Marketplace, where teams find partner tools and services for Claude, among the products for securing code and systems.